ABC Legal's starter kit for Claude Managed Agents took CTO Brandon Fuller a week to build and contains two templates, stored in dedicated git repositories. The first covers event-driven agents, which start the moment something happens, for example when a new job arrives or a document comes back from a court. The second covers scheduled agents, which run on a timer: hourly, daily or weekly. ABC Legal is a U.S.-based legal document delivery company.